**Q: Most resources in the Anthropic Python SDK have a `create` method, so I expected `client.files.create`. How do I actually add, list and remove files?**

On the Files resource, the method that adds a file is named `upload`. The three calls you need look like this:

```python
meta = client.files.upload(**params)      # POST /v1/files
page = client.files.list(**params)        # GET /v1/files
deleted = client.files.delete(file_id)    # DELETE /v1/files/{file_id}
```

`client.files.upload` sends a POST to `/v1/files` and returns `FileMetadata`. Listing uses a GET on the same path and returns `SyncPageCursor[FileMetadata]`, a page of metadata objects. To remove a file, pass its ID to `client.files.delete`, which sends DELETE to `/v1/files/{file_id}` and returns a `DeletedFile`.